Support tickets at an escape-room booking company included a puzzling one: the new puzzle-script fixer "never says what it did." The developer's code made a single request to Claude, ran whatever file command came back, and stopped.

A task with Claude's text editor tool (`str_replace_based_edit_tool`, type `text_editor_20250728`) spans several round trips over the Messages API. With a supported model such as `claude-opus-5-6`, the sequence runs this way. Claude sends a view request in a `tool_use` block. The application reads the file and returns a view result in a `tool_result` block. Claude might then send an edit request, such as `str_replace` or `insert`, and the application makes the edit and returns that result too. After examining and possibly editing the files, Claude gives a complete explanation of what it found and changed. The fixer needs to keep the conversation going until that explanation arrives.